**Encoding a downloaded picture for Claude in TypeScript**

Since tool results carry images inline as base64 and have no URL field, a `fetch` response needs converting. `Buffer.from(await response.arrayBuffer())` captures the bytes, `toString("base64")` encodes them, and the `??` operator substitutes `image/png` when the response has no `content-type` header. Those steps make up the end of a `tool()` handler in the TypeScript Claude Agent SDK, which returns them as an image block:

```typescript
const buffer = Buffer.from(await response.arrayBuffer());
const mimeType = response.headers.get("content-type") ?? "image/png";

return {
  content: [{ type: "image", data: buffer.toString("base64"), mimeType }]
};
```